A legal operations coordinator is writing a short guide for new hires on getting oriented in a matter and keeping its files organized through Claude. She needs the exact tool names to put in it.

The Epiq Discover listing in the Claude marketplace, which provides tools for the Epiq Discover eDiscovery platform, names nine tools that concern projects, files and folders. For projects and what they contain, there are `list_projects`, `create_project`, `get_project_overview`, `list_custodians_and_sources` and `list_fields`. For files and folders, there are `browse_files`, `manage_files`, `manage_folders` and `delete_file`. Her guide should note that `list_projects` belongs to the first step of the workflow, which is to resolve the project before acting. It should also warn that `create_project` and `delete_file` are destructive tools that require human approval.